**`user.message` while the session is at `requires_action`**

A `user.message` event carries the user's text to the agent in Claude Managed Agents (beta). With async tools enabled, which let the agent respond while its tool calls run, the client can send it even when the session is idle at `requires_action` with calls still open. A client that was written to delay messages in that state should simply send them. The agent can respond before a call's result arrives, although that order isn't guaranteed.